`anthropic_beta_organization_webhook`, the organization webhook resource in the Anthropic Terraform provider, has no attribute for the endpoint's signing secret, so Terraform does not store that secret. Once the endpoint has been created, the secret has to be regenerated through the API and the returned value stored. The resource's `id` goes in the place of `{webhook_endpoint_id}`:

```
POST /v1/organizations/webhooks/{webhook_endpoint_id}/regenerate_signing_secret
```